WSL, short for Windows Subsystem for Linux, gives Windows users a way to install Anthropic's `ant` CLI for Claude Platform. The curl install command is run inside it:

```bash
curl -fsSL https://platform.claude.com/install/ant.sh | sh
```

There is a follow-on requirement. If you then run `ant auth login` in WSL, your code, such as a Claude Managed Agents (beta) script, should also run in WSL so that it finds the sign-in.